Documents leaving the company, such as DSAR (data subject access request) response letters, regulator responses and client communications, carry no header from Anthropic's privacy-legal plugin. Data processing agreement reviews, privacy impact assessments, reg-gap analyses, policy-monitor sweeps and triage outputs do, and the wording follows the user's role. Non-lawyers get `RESEARCH NOTES — NOT LEGAL ADVICE — REVIEW WITH A LICENSED ATTORNEY BEFORE ACTING`, while lawyers get `PRIVILEGED & CONFIDENTIAL — ATTORNEY WORK PRODUCT — PREPARED AT THE DIRECTION OF COUNSEL`. The right marking for the jurisdiction and matter should be confirmed before sending. This is the work-product header rule in the plugin's practice profile template (claude-for-legal repository).